**`claude mcp remove`**

`claude mcp remove <name>` removes a Model Context Protocol (MCP) server from Claude Code, where `<name>` is the name the server was registered under.

```bash
claude mcp remove claude-code-docs
```

For a server stored in local config, the command responds with this confirmation:

```text
Removed MCP server "claude-code-docs" from local config
```

A `File modified:` line accompanies the message and shows which file was updated.